**A home-brewing helper starts forgetting temperatures**

To save tokens, the maker of a home-brewing assistant on the Claude API changed its forum search tool. The tool returns one list per sub-query, and whenever a post appears a second time it now prints "already shown above" in place of the text. Since then, some answers omit the fermentation temperature and some sessions repeat searches.

Swapping a repeated passage for a pointer is a known pitfall: the model may run the search again or drop facts it needed.

The sound way to remove duplicates within one search result has no stubs at all. Each passage is printed once, tagged with the queries that returned it, under the same label the model uses to cite it. Earlier turns' results are left untouched. When repeats make up a small share of input tokens, the developer can simply leave them in.